**Below-level materials keep the full standard**

In differentiated materials scored under the k12-teacher-skills rubrics from Anthropic and Learning Commons, the below-level tier still has to contain the whole standard, hardest cases included. Students in that tier receive scaffolding instead of a simplified task. The underlying rule spans all tiers: supports for access add rather than reduce, and nothing drops beneath the standard's cognitive demand unless a scaffold preserves the core challenge. This Rigor (R) check is called grade-level access for all students.